Complex work that overwhelms a single Claude agent can be spread across several agents without opening additional sessions. The session's agent coordinates the others, every agent keeps a context isolated from the rest, and they're able to run side by side. Output quality tends to gain from this arrangement, while a quicker finish is a possible second benefit. Claude Managed Agents offers the capability in beta under the name multiagent orchestration.